**No reply and no notice from `@Claude` in a Slack Connect channel**

An admin sets **How should Claude work in channels with guests** to **Channel only**, yet a mention in a channel shared with another company through Slack Connect gets neither an answer nor an explanation. Three Claude Tag settings produce that silence and are worth checking. The scope may still be on **Legacy (disabled)** under **Claude Tag version**. The channel's name may fit an entry in **Blocked channel patterns**, which blocks replies except in some Enterprise Grid setups. Finally, the **Enable Claude Tag** switch that covers the channel may be off.